Crow is FutureHouse's general-purpose AI agent, specializing in literature search and precise answers. It gathers scientific sources, evaluates the evidence using Claude, and generates scholarly, cited responses to specific scientific questions. The agent follows a systematic workflow that runs from gathering information through to delivering the final answer.